The Eddie AI plugin in the Claude marketplace is used in three steps, as its listing describes them. A user first uploads the footage to Eddie. Next, the user gives Claude the link to the Eddie project. Finally, the user asks Claude for what is needed. The work is then divided between the two: Claude reads the transcripts and checks the shots, and Eddie builds the edit.